Scoped permissions and full audit logging come built in, according to the Claude marketplace listing for a plugin that handles requests from inside the user's client. With it, the listing says, a user can resolve a request, escalate it or leave a comment on it without switching away, so the service becomes a native part of how agents triage requests and act on them. The plugin in question is Risotto.